**I sent Claude `search_result` blocks with type, source, title and content filled in. The answer clearly uses my text, but there are zero citations. What did I miss?**

Most likely the `citations` field. On the Claude API, a `search_result` block (your own content packaged for Claude to cite) has citations disabled by default. Because the field is optional, filling in only the four required fields leaves them off. Turn them on explicitly:

```json
{
  "type": "search_result",
  "source": "https://example.com/article",
  "title": "Article Title",
  "content": [{"type": "text", "text": "The actual content of the search result..."}],
  "citations": {"enabled": true}
}
```

Apply this to every search result in the request, since they all have to share one setting.